Thin-file, unbanked and credit-invisible individuals can be creditworthy yet underserved, and Anthropic's guide "Building effective AI agents" describes an agent that it says lets financial institutions widen access for them. In approximately 90 seconds the agent delivers an auditable risk report. Its work includes spotting fraud in PDFs and images, surfacing risky transactions, and confirming applicant details with know-your-customer (KYC) and know-your-business (KYB) checks. This agent is Inscribe's AI Fraud Analyst, which runs on Claude.